**Code review: the merge step of a contract summarizer (Claude API, Python SDK)**

The change under review adds meta-summarization, which summarizes pieces of a long document separately and then merges those summaries. The submitted merge step, with `client = anthropic.Anthropic()`:

```python
response = client.messages.create(
    model="claude-opus-5-6",
    max_tokens=16000,
    messages=[{"role": "user", "content": "Combine: " + "".join(chunk_summaries)}],
)
return response.content[0].text
```

**Structure the merge prompt.** Anthropic's example for sublease agreements puts the joined summaries inside `<chunked_summaries>` tags and then restates the details to extract. It asks for bullet points nested in an XML header per section, for instance `<parties involved>`. It also tells Claude to write "Not specified" where information is not explicitly stated and to skip any preamble. The submitted prompt has none of these instructions.

**Add a system prompt.** That example passes `system="You are a legal expert that summarizes notes on one document."` on the merging call.

**Select the text block by type.** Indexing position 0 assumes that the first block is text. The example filters on type and returns the first text block found:

```python
return next(block.text for block in response.content if block.type == "text")
```

**Match the chunking if you want the same baseline.** The example's `summarize_long_document` function defaults to `model="claude-opus-5-6"` and `max_tokens=16000`, as this change does. It summarizes each chunk in turn before a single final merge request, and it slices text by characters:

```python
def chunk_text(text, chunk_size=20000):
    return [text[i : i + chunk_size] for i in range(0, len(text), chunk_size)]
```

**Keep the path available for shorter files.** Documents beyond Claude's context window and groups of related documents require this technique. Documents that fit do not strictly need it, yet it often recovers important details that a single pass missed.